Amara is a freelance developer with two clients. Each client publishes a catalog of Claude Code plugins, and by coincidence both catalogs call themselves `dev-tools`. She already has the first one registered and wants the second alongside it.

Claude Code does not allow that combination. A plugin marketplace is identified by the `name` key in its `marketplace.json` file, and each user registers one marketplace per `name`. One person therefore can't have two marketplaces with the same name registered at once. The name is also what users type after `@` in a plugin id such as `my-plugin@my-marketplace`.

For Amara to hold both catalogs at the same time, their names have to differ. She asks the second client's maintainer to choose a more distinctive `name`, such as `northwind-dev-tools`, that also avoids Claude Code's reserved names.